**Q: My plan is to save the Stripe connector in Claude Tag now and switch it on for the finance channel later. It stays off until I enable it somewhere, doesn't it?**

A: Not if it's your first Stripe credential added there. The first credential you add for a service such as Stripe from the **Claude's connectors** tab is on in every workspace and channel as soon as you save it. Claude could then answer billing and subscription questions well beyond your finance channel. If you want narrower reach, check where a new connector applies before you save, which means before you click **Connect** in the Stripe connect form.